**Rough math check: 2 million tokens in and 1 million out on Claude Fable 5. What's the bill, and can I cut it?**

At base prices, $70. Claude Fable 5 charges $10 per million input tokens and $50 per million output tokens, so 2 million input tokens cost $20 and 1 million output tokens cost $50.

Sending the same work through the Batch API halves the total. Batch requests receive a 50% discount on input and on output alike, which brings Claude Fable 5 to $5 and $25 per million tokens and this job to $35. Output is priced at five times the input rate on this model, so reply length accounts for most of the cost in your example. These figures leave out prompt caching, which has its own rates.